**Keeping React sharing state correct when a Zoom share ends**

A local screen share in the Zoom Video SDK for Web can end because the user stops it or because the user is forced to stop, so a React flag such as `isSharing` has to follow both cases. A voluntary stop goes through `stream.stopShareScreen()`, and a forced one arrives as the `passively-stop-share` event, whose handler resets the flag to false. Sharing begins by handing `stream.startShareScreen` a canvas made with `document.createElement('canvas')`. The component written this way is `ScreenShare`, from the partner-built Zoom plugin in anthropics/knowledge-work-plugins.

```typescript
const canvas = document.createElement('canvas');
await stream.startShareScreen(canvas);
setIsSharing(true);

const handlePassiveStop = () => {
  setIsSharing(false);
};
client.on('passively-stop-share', handlePassiveStop);
```